**How to set up debugging for a Zoom Windows Meeting SDK application**

These steps follow the "Common Issues & Troubleshooting Checklist" in the partner-built Zoom plugin, a Claude plugin for building and debugging Zoom integrations that lives in the `anthropics/knowledge-work-plugins` GitHub repository.

**1. Confirm the SDK version.** The checklist targets SDK v6.7.2.26830. Open `SDK/x64/version.txt`, or view the properties of `sdk.dll` and select the Details tab. The check matters because required callback methods, error codes and API behavior differ between versions.

**2. Turn on logs and crash dumps.** Both are fields of the `InitParam` struct:

```cpp
InitParam initParam;
initParam.enableLogByDefault = true;  // Enable logs
initParam.enableGenerateDump = true;   // Enable crash dumps
```

The logs appear in `%APPDATA%\Zoom\logs\`, which expands to `C:\Users\[username]\AppData\Roaming\Zoom\logs\`.

**3. Prove that callbacks run.** A callback is a method in your event listener that the SDK calls to report a result. Print something inside it, such as the `AuthResult` code:

```cpp
void AuthServiceEventListener::onAuthenticationReturn(AuthResult ret) {
    std::cout << "[DEBUG] onAuthenticationReturn called! Code: " << ret << std::endl;
    // Your logic here
}
```

Debugger breakpoints in `onAuthenticationReturn()` and `onMeetingStatusChanged()` serve the same purpose.

**4. Interpret the result.** Breakpoints that are never reached point to a message loop issue. When they are reached but the code is wrong, the checklist calls it a logic issue.

**5. Repair silent callbacks.** Add a Windows message loop, and verify that `SetEvent()`, which registers the listener, is called first. The checklist's quick reference prescribes the same message loop for an authentication timeout and links to a separate guide, `windows-message-loop.md`.